In the geometry estimate contract of Anthropic's claude-for-manufacturing plugin, `draft` is the only value of `approval.status` that a skill emits. The contract words it as "The skill emits `draft`, always." The `rfq-to-quote` skill produces the estimate at its design step, and the skill that built the model never marks that model confirmed. Moving the status is reserved for the estimator, who does so at Gate 3, the review point after which `quote-build` derives hours from the estimate.